`/subtitles` is the command in the VideoDB plugin for Claude that burns subtitles into a video. It takes a YouTube link, URL or m- id, then a style such as "white on black box" or "translate to Spanish":

```
/videodb:subtitles <YouTube link, URL or m- id> [style, e.g. "white on black box" or "translate to Spanish"]
```

For the transcript as text, the plugin's marketplace listing directs users to `/videodb:transcript` instead.